**An "interrupted" entry in session history after a pause**

"Interrupted" in a session's history is no guarantee that a call did nothing. On a self-hosted Claude Managed Agents server, any worker can start a queued command or file write while the agent is `pausing`, including one recorded as interrupted. MCP and custom tool calls that were already sent can also finish. The follow-up depends on the kind of call. For commands and file writes, stop the sandbox and check whether the last tool calls took effect. For MCP and custom tools, stop your application and read the tool's own records.